# Code review: dropping the `tools/list` warmup from an MCP client

**Change under review:** an MCP (Model Context Protocol) client moves from the experimental tasks of the `2025-11-25` specification to the Tasks extension design in SEP-2663, a proposal created on 2026-04-27.

**Comment 1: the warmup call can go.** The old client called `tools/list` before any task-augmented request. It had to, because support was declared in two places: the method-level capability `tasks.requests.tools.call` said that `tools/call` MAY be task-augmented, and the tool-level field `execution.taskSupport` said whether a given tool accepted it. A client MUST NOT include the `task` parameter when the method or tool lacks support, so attaching `task` to every request was not an option. SEP-2663 calls this handshake fragile and eliminates both the warmup and the per-request opt-in.

**Comment 2: declare the extension.** The extension capability is now the single handshake point. It goes in the client's per-request capabilities:

```jsonc
{
  "params": {
    "_meta": {
      "io.modelcontextprotocol/clientCapabilities": {
        "extensions": {
          "io.modelcontextprotocol/tasks": {},
        },
      },
    },
  },
}
```

**Comment 3: handle both response forms.** The patch still assumes that a request without a `task` flag always yields a final result. Under SEP-2663, a server may return a task unsolicited, in response to an ordinary request. The server chooses per request whether to materialize one, so any `tools/call` that declares the capability can come back as an asynchronous task handle. The client needs a path that polls for the eventual result.

**Before merging:** SEP-2663 is a Final, historical record, so check the behavior against the current MCP specification and its changelog.